**Q: Can my app be notified when Zoom's background-mask feature gets switched on or off during a meeting?**

It can. In the Zoom Windows Meeting SDK that feature is alpha channel mode, which a meeting host with a raw streaming token can enable to get a mask for removing participant backgrounds. To observe changes, implement `IMeetingVideoCtrlEvent` and override `onVideoAlphaChannelStatusChanged(bool isAlphaModeOn)`. The boolean argument says whether the mode is on. The Zoom plugin's raw video capture guide gives this listener:

```cpp
class VideoCtrlEventListener : public IMeetingVideoCtrlEvent {
public:
    void onVideoAlphaChannelStatusChanged(bool isAlphaModeOn) override {
        std::cout << "[ALPHA] Alpha channel mode: " 
                  << (isAlphaModeOn ? "ON" : "OFF") << std::endl;
    }
    
    // ... other IMeetingVideoCtrlEvent methods
};
```